Marta runs operations for a ticketing site. Her agent can already watch systems and tell her what broke, but she still makes every repair herself and writes up the incident afterward. She wants an example of an agent that takes the next step.

That example is recipe 03, "The Site Reliability Agent", in the Claude Agent SDK foundations sequence of the anthropics/claude-cookbooks repository. It moves from read-only observation to read-write remediation. The recipe builds an SRE incident response agent that investigates production incidents, diagnoses root causes, applies fixes and documents the results, all autonomously. Its scope is the whole incident lifecycle, from detection through remediation to post-mortem documentation.

Marta opens `03_The_site_reliability_agent.ipynb` in the `claude_agent_sdk` folder and finds the companion code in `site_reliability_agent/`. To set up the project, she runs:

```
git clone https://github.com/anthropics/claude-cookbooks.git
cd claude-cookbooks/claude_agent_sdk
uv sync
```